**Our IAM policy on Claude Platform on AWS denies `aws-external-anthropic:Create*`, `Delete*` and `Archive*`, but the role can still send events into existing sessions and delete session resources. What did we miss?**

You missed `UpdateSession`. Any write to an existing session's events, resources or threads maps to that action, whatever the HTTP method or path suggests. Its routes are:

```text
POST /v1/sessions/{id}
POST /v1/sessions/{id}/events
POST /v1/sessions/{id}/resources
POST /v1/sessions/{id}/resources/{id}
DELETE /v1/sessions/{id}/resources/{id}
POST /v1/sessions/{id}/threads/{id}/archive
```

None of your three wildcards matches the name `UpdateSession`. The role therefore keeps the ability to send events, add or delete session resources, and archive session threads. Add a deny for `aws-external-anthropic:UpdateSession` to close those routes.